# Put new information last instead of rewriting what came first

Your app needs to tell Claude something new halfway through a conversation, and today it does so by editing earlier content. On models with preserved thinking, such as `claude-mythos-5-1`, that edit invalidates later thinking blocks and can bring the 400 "bound to a different conversation". Starting fresh conversations is no lasting escape, as they can get the error too until the editing stops. Send the update at the end instead. This pattern, the lasting cure, is called an append-only integration.